While comparing coding agents for his department, a technical architect writes down three questions: which certifications the vendor names, whether data is encrypted, and where the agent's work physically runs.

Anthropic answers all three for Claude Code for Enterprise. It names SOC 2 Type II, ISO 27001 and ISO 42001 certification as part of the enterprise governance that is built in. It states that Claude Code for Enterprise is encrypted in transit and at rest.

Where the work runs depends on the kind of session. A local session runs on the user's own machine and calls the model API directly. A cloud session runs in an isolated virtual machine.